**Anthropic's support-desk evaluation of unaudited prompts**

Anthropic's support-desk evaluation measured what happens when prompts written for an older Claude model are run on a newer one. Prompts carried over without an audit cost noticeably more per ticket on the newer model, and accuracy did not change. Audited versions of the prompts were cheaper, and in one migration they were also more accurate. The explanation given is over-work: text written for the older model makes the newer model do more than the task calls for. Current figures are on Anthropic's Cost Optimization page.